To show a co-browsing session inside an agent dashboard, next to case details such as the case number and customer name, the Zoom plugin's customer support example in anthropics/knowledge-work-plugins embeds an iframe with the id `cobrowse-frame`. Once the portal holds the agent's token, it points the frame's `src` at a Zoom-hosted page and appends the token as `access_token`. The page it loads is the Zoom Cobrowse `frame-templates/desk` template.

```javascript
const { token } = await response.json();

const iframe = document.getElementById("cobrowse-frame");
iframe.src = `https://us01-zcb.zoom.us/sdkapi/zcb/frame-templates/desk?access_token=${token}`;
```